**Two ways a plugin ends up on a fallback value**

Members of a Claude Enterprise organization can get a fallback access level in two situations. First, a plugin you create with the Plugins API carries no setting of its own, so its marketplace's default applies, and the plugin is hidden (`not_available`) if nobody has set that default. Second, when a group is deleted, whatever it held disappears from all plugins, so former members no longer get that group's value. Both cases are governed by the plugin's installation settings.